Configuring how Claude Code exports OpenTelemetry data can be done with the standard OpenTelemetry exporter variables. The exporters for metrics and logs are set with `OTEL_METRICS_EXPORTER` and `OTEL_LOGS_EXPORTER`. The OTLP endpoint, protocol, and headers use `OTEL_EXPORTER_OTLP_ENDPOINT`, `OTEL_EXPORTER_OTLP_PROTOCOL`, and `OTEL_EXPORTER_OTLP_HEADERS`. The metric export interval comes from `OTEL_METRIC_EXPORT_INTERVAL`, and resource attributes come from `OTEL_RESOURCE_ATTRIBUTES`. Signal-specific variants of these variables work in Claude Code as well.